**What happens after the temporary increase**

Two analysts at a hotel group received automatic increases to their Claude spending caps. Their manager, planning next month's costs, asks what each will fall back to.

List Effective Spend Limits (`GET /v1/organizations/spend_limits/effective`) in the Claude API gives the answer in `auto_raise.reverts_to`, which has two variants.

```json
{ "type": "amount", "amount": "50000" }
{ "type": "inherited" }
```

Type `amount` means the member had a per-user limit before the raise, and the revert restores that earlier `amount`, expressed in the minor unit of the limit's `currency`. Type `inherited` means the member had no per-user limit for this period beforehand. The revert then removes the limit, and any inherited limit applies again.

The first analyst, billed in USD, returns to $500; the second returns to any inherited limit. Only Claude Enterprise organizations are supported, not Claude Console organizations.